Who refreshes the OAuth tokens when an agent calls authenticated MCP tools during a session? In the Claude Managed Agents beta, Anthropic does it for the developer, provided that the credentials are stored in a vault and the session references that vault. A vault is the resource holding the stored OAuth credentials. The reference is set when the session is created, by listing the vault's ID in the `vault_ids` parameter of the create request.